**Ctrl+F and Alt+↑/↓ in the Claude Code agents view**

Ctrl+F finds a session by name in the agents view, and Alt+↑/↓ jumps between its groups. Claude Code 2.1.288 added both on October 2, 2026, and made them, along with rename, rebindable in keybindings.json. The release also changed Enter: with Ctrl+F search or the `n:` filter, it opened the session whose name matches best instead of the top row.